**`BedrockBackend` in the Java SDK**

`BedrockBackend` (`com.anthropic.bedrock.backends.BedrockBackend`) connects Anthropic's Java client to Claude on Amazon Bedrock. `BedrockBackend.fromEnv()` uses the default AWS credential provider chain, and its result goes to `.backend(...)` on the `AnthropicOkHttpClient` builder. The request below targets Claude Opus 4.6. As a model numbered 4.6 or lower, it doesn't support API version `2026-10-21` on Bedrock, so use the SDK's last major version before that API version.

```java
import com.anthropic.bedrock.backends.BedrockBackend;
import com.anthropic.client.AnthropicClient;
import com.anthropic.client.okhttp.AnthropicOkHttpClient;
import com.anthropic.models.messages.Message;
import com.anthropic.models.messages.MessageCreateParams;

void main() {
    AnthropicClient client = AnthropicOkHttpClient.builder()
        .backend(BedrockBackend.fromEnv())
        .build();

    Message message = client.messages().create(
        MessageCreateParams.builder()
            .model("global.anthropic.claude-opus-4-6-v1")
            .maxTokens(256)
            .addUserMessage("Hello, world")
            .build()
    );

    IO.println(message.content());
}
```